**Why did polling on my MCP task slow down in a cloud session?**

*My server sends `pollIntervalMs: 2000`. In a Claude Code cloud session, my logs show status checks getting further apart as the job goes on. Did I break something?*

That pattern is expected. In Claude Code cloud sessions and claude.ai chats, status checks on an MCP (Model Context Protocol) task can come less often than your `pollIntervalMs` asks, and the task's age matters. Allow for checks that slow to every 10 seconds once the task is a minute old, and to every 30 seconds after 10 minutes. As a server author, plan around those intervals, and don't build logic that depends on a `tasks/get` request arriving every two seconds for the whole run.